**Q: My scheduled run on self-hosted Claude Managed Agents is marked successful, but the nightly report never showed up. Doesn't success mean the agent completed the task?**

Success means less than that. For each run of a scheduled deployment, the self-hosted server starts a new session, and the run counts as a success as soon as that session starts. It still counts as one if a model call then fails.

A successful run therefore tells you that the schedule fired and a session began, and says nothing about whether your report was written. To confirm that the agent finished the work, read the session history for that run. Do this whenever you need to know the outcome of the task itself, as with your missing report.